Mei sells handmade ceramics, and her business card is all soft curves and muted glaze tones. The black, blocky scannable square she pasted onto it from a free generator looks as if it belongs to another company.

Claude can generate a custom-styled QR code that links to her website. She gives Claude the web address, uploads her branding guidelines and describes the style she wants, using wording like this:

```
QR code to my website (make this with rounded corners instead of blocky squares—more organic and unique)
```

Claude can place the rounded-corner code on the business card it designs and also supply it as a separate high-resolution PNG file. To keep the card uncluttered, Mei adds a line to the same prompt asking that the QR code have clear space around it.